An independent accountant has a client whose wallet holds a little ether on the main network and a little more on a second network. She needs each holding checked separately.

The tres-asset-balance-validation skill, part of the TRES Finance plugin for Claude Code, does this by default. Its rule for native tokens (ETH, BNB and the like) in multi-chain wallets is to match per chain first and aggregate only as a last resort. For each TRES Finance native token balance, it uses the balance's platform context to find the DeBank entry with the same symbol and chain. The skill's own example is a wallet with 0.00956 ETH on Ethereum and 0.001168 ETH on Arbitrum. That wallet should yield two comparison rows, one matched to DeBank's `chain: "eth"` entry and one to `chain: "arb"`, which keeps any gap tied to a specific chain.